A developer may want Claude Code's tools and capabilities inside an agent of their own design, deciding for themselves how the work is orchestrated, what tool access is granted and which permissions apply. For a fully custom workflow of that kind, with complete control over all three areas, Anthropic's offering is the Agent SDK, which is used to build custom agents on top of what Claude Code can do.